Chart generation should not begin until the valuation passes four checks in Anthropic's equity research initiation workflow. A price target must be set. More than one method must have been used, with discounted cash flow (DCF) plus comparable companies as the floor. The DCF sensitivity table must be finished, and the table of comparable companies must contain its statistical summary. Together these form the verification step that closes Task 3 before Task 4 in the initiating-coverage skill, part of the financial-services GitHub repository.